**Q: A colleague's pull request gives someone the role `admin` on a Claude Platform workspace. I have a feeling that's the wrong name. What are the real ones?**

Your feeling is right: `admin` is an organization role in a Claude Console organization. Roles on a workspace have their own names, and all four start with `workspace_`:

- `workspace_user`
- `workspace_developer`
- `workspace_admin`
- `workspace_billing`

The pull request most likely means `workspace_admin`. The prefix makes review easy, since any unprefixed string such as `user`, `developer`, `billing` or `claude_code_user` belongs to the organization level. Claude Code has no counterpart among the four workspace roles. Workspace members are managed through the Admin API, although those endpoints are unavailable on Claude Platform on AWS.